Setting `response` in a Claude Agent SDK reply to `AskUserQuestion` changes what Claude sees. Claude receives "The user responded: …" and not the per-question answer list. For that reason `response` is the wrong place for text a user typed for one particular question, such as through an "Other" option. That text belongs in `answers[question]`, keyed by the question's text:

```jsonc
{
  "questions": [
    // ...
  ],
  "answers": {
    "How should I format the output?": "A table with three columns"
  }
}
```